When a restaurant cancels its subscription to a menu-writing tool, a cleanup job must cut the restaurant's link to Claude. The job can't reach the token store, but it does know the restaurant's record IDs.

The revocation endpoint of Claude Platform OAuth (beta) covers this. It follows token revocation (RFC 7009) and also accepts connection IDs and user profile IDs. A connection is the record of a link to your app, and a user profile is your Claude organization's record for one customer.

```http
POST https://auth.claude.com/v1/oauth/revoke
Content-Type: application/json

{
  "client_id": "YOUR_CLIENT_ID",
  "client_assertion_type": "urn:ietf:params:oauth:client-assertion-type:jwt-bearer",
  "client_assertion": "JWT_FROM_YOUR_IDENTITY_PROVIDER",
  "user_profile_id": "THE_PROFILE_ID"
}
```

Send exactly one of `token`, `connection_id`, and `user_profile_id`; none or several returns `invalid_request`. A profile with too many connections for one request also returns `invalid_request`, possibly after ending some, so end the rest with each `connection_id`.